# Worked example: one failure or a broken rule in the Claude Code Migration Kit

The Claude Code Migration Kit, a set of prompts, templates and scripts for language migrations with Claude Code, applies one doctrine at every step: "you don't fix the code — you fix the process that produced the code." This hypothetical case follows a nullability question through the first three steps.

**Step 1.** The target language requires nullability to be stated where the old language left it implicit. Running `prompts/02` with `templates/inventory.tsv` yields the gap inventory, one flat table of every site with such a demand, covering ownership, lifetimes and interface contracts as well. If two agents could translate those sites differently, the choice belongs in the rulebook, which decides it once.

**Step 2.** `prompts/03-stress-test.md` tries the rules on a handful of nasty files through a dual-translation bakeoff and a pilot run. Suppose the bakeoff exposes a flaw in the nullability rule. The trial translations do not carry forward; rule changes are the step's only surviving output.

**Step 3.** `prompts/04-translation-kickoff.md` and `scripts/queue_runner.mjs` fan the work out over a mechanical queue, with no compiler run yet. An implementer greps the gap inventory rather than reading it top to bottom, two adversarial reviewers examine the unit, and a fixer completes the team.

**Two possible outcomes.**
- *One unit mishandles a nullable value.* This is an individual failure, and a fixer agent burns it down.
- *The same mistake recurs across many units.* The recurrence indicts the rule, so the rule gets amended.